On a Monday morning, a support lead at a language-learning app sees complaints that some customers have a new lesson screen and others do not. He knows roughly what the switch is called. He wants to learn who it is aimed at, what changed recently, and whether a related test has numbers yet.

The Statsig connector for Claude, listed on the Claude marketplace, covers each of these questions. Once Claude is connected to his Statsig project, he can find resources by name and review their targeting and configuration history. The connector inspects four kinds of resource: feature flags, experiments, dynamic configs, and metrics. It can also retrieve available experiment results.

He could ask Claude to find the flag by name, show its targeting and history, and then fetch whatever results are available for the related experiment.